**Pager went off: all 60 of our linked customers got `invalid_grant` in the same minute. Do we email everyone a relink request?**

Not yet. Stop refreshing them, since `invalid_grant` on a Linked billing refresh (Claude Platform OAuth, beta) means that the token can't be used now, and the response gives no reason. When every customer fails at the same time, look for a cause on your side, such as an archived workspace.

Before relinking anyone, also rule out a suspended customer organization. Anthropic support, or your Anthropic account team if you have one, can tell you. For a suspended customer, don't unlink, and keep the refresh token, because it works again after the suspension ends.